Before a college committee approves any AI tool, its members put a list of questions to the registrar. Does the vendor address student data? Will what people type be used to train the vendor's models?

For Claude, the registrar can report three statements that Anthropic makes on its higher education page. First, Anthropic says Claude meets the compliance requirements that higher education institutions have for student data. Second, Anthropic says it only uses data to train or improve its models when it is given permission. Third, the company says its security standards are designed to meet institutional compliance needs.

The condition in the second statement answers the committee's training question: by Anthropic's account, that use of data depends on permission being given.